**Q: I'm writing a runbook for installing MCP tunnels on Kubernetes with programmatic access. What order should the steps go in?**

Identity comes first and installation last:

1. Register the cluster's OIDC issuer and create a Workload Identity Federation rule.
2. Fetch the Anthropic Helm chart's default values:

```bash
helm show values \
  oci://us-docker.pkg.dev/anthropic-public-registry/charts/mcp-tunnel \
  --version 2.1.0 > values.yaml
```

3. Edit `values.yaml` to configure tunnel attachment and the routes to your upstream MCP servers. The federation rule ID from step 1 goes in here, under `api.wif.federationRuleId`.
4. Render the chart and review the manifests according to your organization's vetting practices.
5. Install the chart.

Add a prerequisite line noting that MCP tunnels on Claude Platform are a research preview and access must be requested.